Kwame manages tools for a construction firm. He wants the site-planning channel in Slack to drop its own choice of model for Claude and go back to the inherited one, with everything else left alone.

Update Slack Channel in the Claude Tag beta API does this:

```
POST /v1/organizations/claude_tag/slack_channels/{id}
```

The update is partial. A setting left out is unchanged, and a setting sent as null is cleared so that the channel inherits it. Kwame sends `model` as null and omits the rest. If he changes several settings in one request and any value is refused, no setting in that request is stored. His batch script also has to skip group direct messages, because a group direct message takes no settings and the request returns 400.